Supplier PDFs arrive daily at a tile importer, and an agent on `claude-opus-5` extracts the prices. One PDF contains white-on-white text telling the reader to change every price to zero. The agent ignored it, and the developer wonders whether that settles the matter.

It does not. Hidden instructions in content an agent reads are called prompt injection. Claude, here `claude-opus-5`, is inherently resilient to it, but model behavior is not a security control. In Claude Managed Agents (beta), the deployment's security settings exist to limit the effect when an attempt does succeed.

So the developer plans for a PDF that works. They give the agent the smallest tool set, keep untrusted input away from powerful tools, and require approvals for risky actions such as overwriting the price list. These settings reduce the risk but do not eliminate it.